Phase 5 of the Parameter Fixation Strategy reference is titled "Which Parameter Should You Fix?" The reference belongs to the scientific-problem-selection skill in Anthropic's bio-research plugin, kept in the knowledge-work-plugins repository. A parameter here is a choice that defines a research project, such as its system or method. The phase poses four strategic questions: what can you prototype quickly, what are people around you unusually good at, what do you enjoy so much you don't think of it as work, and what is your competitive advantage.